A hotel lobby display was meant to show a one-sentence welcome written by Claude. Instead it showed curly braces and token counts, because the developer had saved the terminal command's entire output as the sign text.

`ant messages create`, the `ant` CLI's subcommand for the Messages API, returns the full API object. A greeting sent to `claude-opus-5-6` produces this shape:

```json
{
  "model": "claude-opus-5-6",
  "id": "msg_01YMmR5XodC5nTqMxLZMKaq6",
  "type": "message",
  "role": "assistant",
  "content": [
    {
      "type": "text",
      "text": "Hello! How are you doing today? Is there something I can help you with?"
    }
  ],
  "stop_reason": "end_turn",
  "usage": { "input_tokens": 27, "output_tokens": 20 /*, ... */ }
}
```

The reply lives in `content`, in a block whose `type` is `text`. Around it are `model`, `id`, `type`, `role`, `stop_reason` and `usage`, which counts `input_tokens` and `output_tokens`. To get only the sentence, the developer can extract that field with the CLI's built-in `--transform` query.